**The OAuth 2.1 flow and token request in MCP authorization**

The OAuth 2.1 authorization flow runs between the MCP client and the authorization server. In the example flow of the Model Context Protocol (MCP) specification, version 2026-07-28, it begins after the client has retrieved the authorization server metadata. Next comes the token request, which the client addresses to the authorization server and not to the MCP server. The authorization server responds with an access token.